# Authority and Trust in an Append-Only Transcript

An agent often learns something after its conversation has begun. On Claude API models with preserved thinking, including Claude Fable 5.2, Claude Fable 5.1 and Sonnet 5.5+, that knowledge cannot be written into the head of the request, because every `thinking` block is checked against the `system` prompt, `tools` and messages that preceded it. The information goes at the tail, and the message type depends on who stands behind the text.

A developer's own change of instructions fits a mid-conversation `role: "system"` message. Such a message speaks with system-prompt authority, so it is as strong as re-rendering the prompt would have been. It also joins the record used to check later thinking blocks, and earlier blocks remain valid. In request JSON, following a user message:

```json
{"role": "system", "content": "Primary working directory: /repo/worktrees/x (was /repo)"}
```

File content is sorted by the user's expectations. A file that the user expects Claude to follow may be placed in a user message. Content that the user would not expect Claude to trust, for instance stored memory or a file that other people can edit, belongs only in a `tool_result`.

Consider a harness that pastes stored memory into `system`. Moving it to a `tool_result` is the right design, but the rollout needs care: any fix that touches `system`, `tools` or the opening message is itself an edit to the checked record. The general rule, which has some exceptions, is that running conversations continue with the values from their last successful request. Conversations that begin after the fix use the new layout from their first request.